**What happens when a subagent hangs in a Python Agent SDK session? Do I lose its work, and will a long but busy subagent get killed too?**

Claude Code watches subagents with a stall timer, whose length comes from the `CLAUDE_ASYNC_AGENT_STALL_TIMEOUT_MS` environment variable that you pass through `ClaudeAgentOptions.env`. Each stream event resets the timer, so it measures the silence since the last event and not the subagent's total running time. A subagent that keeps producing stream events doesn't trip it.

When the timer does run out, Claude Code aborts the subagent and tells the parent about the stall. A background subagent gets two further steps: its task is marked failed, and any partial result is attached, so partial output from a background subagent comes along with the failure.